Two engineers at a hotel booking startup are building a tool that sends guest complaints to the right team with Claude. One experiments on his laptop. The other is preparing the backend service that will process tickets. Both need a way to authenticate their calls, and they wonder whether the same method suits both settings.

A ticket routing project needs a credential for the Claude API, and two of the options match these situations. Workload Identity Federation is an option for a service, so it fits the backend that handles incoming guest tickets. CLI sign-in is an option for a developer's own machine, so it fits the laptop experiments. The credential is one prerequisite for the project, alongside the installed Anthropic SDK, access to the ticketing system and historical tickets for testing.